**Troubleshooting: common missteps when bringing a topic to the MCP Auth IG**

The Authorization Interest Group (Auth IG) of the Model Context Protocol has a defined scope and a simple way of working. These entries cover situations where contributors get redirected.

**Symptom: you asked for a new subgroup for your authorization topic and were pointed to a thread.**
Cause: the Auth IG holds its discussion and reaches rough consensus in one channel, `#auth-ig`, and on one recurring call. It produces drafts and demos instead of spinning up new standing groups.
Fix: open or join a thread in `#auth-ig` for the topic.

**Symptom: your question about signing users in to your app was called out of scope.**
Cause: the way a host application authenticates its own end users is the host's concern and not part of the protocol.
Fix: settle it within the host application.

**Symptom: your post on mTLS or certificates was redirected.**
Cause: TLS, mTLS, and certificate handling are transport security.
Fix: raise it with the Transports WG.

**Symptom: your proposal on verifying a server's provenance was redirected.**
Cause: server identity, provenance, and trust signalling are owned elsewhere.
Fix: bring it to the Server Card / Registry efforts.

**Symptom: you are unsure whether your draft is ready to show.**
Cause: assuming that a SEP (a proposal in MCP's SEP process) must be filed first.
Fix: authorization SEPs, ext-auth extension drafts, reference implementations, and demos can be shown on the call or in threads both before and during the SEP process. Meeting notes capture the group's rough consensus for sponsors and Core Maintainers. If you have only a problem statement, use-case catalogue, or recommendation, post it in a `#auth-ig` thread or on the SEP pull request for its authors.